Whether an eval gets a full viewer or a lighter report depends on which builder script is present on disk. The claude-api skill prefers the full one and falls back to the lite one, and both run under Node with the same single argument, the flow directory `.claude/hillclimb/<flow>/`.

```bash
R="<base directory>/shared/evals/report"
B="$R/build-report.mjs"; [ -f "$B" ] || B="$R/build-report-lite.mjs"
node "$B" .claude/hillclimb/<flow>/
```

Here `<base directory>` is the "Base directory for this skill" shown when the skill loads. The two scripts are `build-report.mjs` and `build-report-lite.mjs`.